**I'm new to Claude Code. I was attached to a background session, half-wrote a long prompt, and set it aside with Ctrl+S. Then the session's process got stopped. Did I lose my draft?**

Your typed text is safe. Pressing `Ctrl+S` while attached stashes the prompt, and Claude Code keeps that stash with the background session even when its process is stopped or restarted. Reopen the session and press `Ctrl+S` again to bring the text back. There is one exception: pasted content in the stash doesn't survive the restart, so anything you pasted into the draft needs to be pasted again. Background sessions are part of agent view, which is in research preview, and its keyboard shortcuts may change.